While checking on his work in Claude Code's agent view, a backend developer named Kwame notices this line:

```
login required — run /login
```

Signing in again looks like the obvious response, but he should first read whatever comes after that line. If another known Claude Code error message follows `login required — run /login`, the fix for that more specific message is the one to apply. For example, if the following text were `no usable credential — see detail`, Kwame would run `/status` before `/login`, because logging in to another account with `/login` replaces an Enterprise Admin Console sign-in.

When no other known error message follows the line in agent view, Kwame simply runs the command it names:

```
/login
```